The rest of a ski resort's codebase expects one finished reply per call, so its developer wants Claude's very long lift-operations manual delivered the same way. He has avoided incremental delivery because he assumes he would have to glue the pieces together himself.

Two behaviors of the Anthropic SDK matter here. First, it validates that a non-streaming Messages API request is not expected to exceed a 10-minute timeout, so a very long generation is a poor match for a plain call. Second, the SDK can consume a stream on his behalf and hand back the complete `Message` object, identical to what a non-streaming call returns.

In the Python SDK, he opens the request with `client.messages.stream()` and calls `get_final_message()` on the resulting stream. No event handling is needed, and the downstream code receives the object it already knows.